Some of Claude's lookups in a brewery's batch-tracking tool succeed and some fail, with no visible pattern. The engineer fixed a wrong identifier on the original server last week and assumed that the two servers added later would simply sit idle.

They don't. In a Docker Compose install of a Claude Enterprise MCP tunnel with your own server certificate, an added host with a wrong domain or ID still takes calls and fails them. The remedy is to correct `TUNNEL_DOMAIN` or `TUNNEL_ID` in `.env` on each added host that has a wrong value. Since the brewery's tunnel ID is new, each of those hosts also needs a connect token from the correct tunnel, which an Owner provides and which is stored in `data/connect-token`. The change is then applied on each changed host, one at a time. Research preview tunnels need release 3.0.0 or later.